Every new hire on Priya's backend team gets the same onboarding chore: add the company's plugin catalog to Claude Code by hand. Half of them skip it and later ask why their teammates' tools are missing.

Claude Code calls such a catalog a plugin marketplace, and the setting `extraKnownMarketplaces` removes the manual step. It registers additional marketplaces by name, and Claude Code registers each listed marketplace it doesn't already know.

Priya has two routes. If she commits the key to the repository's `.claude/settings.json`, people who open the repository get the marketplace once they accept the workspace trust dialog for that folder. If her administrator puts it in managed settings, everyone those settings reach gets it.

```json
{
  "extraKnownMarketplaces": {
    "acme-tools": {
      "source": {
        "source": "github",
        "repo": "acme-corp/claude-plugins"
      }
    }
  }
}
```